**PowerShell, `ant` CLI, tab completion. What do I run to try it right now, and what do I run to keep it?**

Two commands cover it for `ant`, the Claude API's command-line tool. To load completion, generate the script and evaluate it:

```powershell
ant '@completion' pwsh | Out-String | Invoke-Expression
```

To have it persist across sessions, append the script to your PowerShell profile:

```powershell
ant '@completion' pwsh >> $PROFILE
```

Copy two details exactly. The shell name that `ant` expects for PowerShell is `pwsh`. Both commands also put single quotes around `@completion`, unlike the bash, zsh and fish versions, where it is written bare.